# Troubleshooting the Claude for Government Compliance API feed

**Every call returns a 400 error, although the key worked before.**
Check whether a tenant administrator turned off the **Compliance API** setting on the tenant Config page. While it is off, all calls to `/gateway-api/v1/compliance/activities` return 400, including those made with keys that were valid earlier, and no one can create a key for this API in the organization or tenant admin portal. Existing keys can still be listed and revoked in both portals.

**The collector points at `api.anthropic.com`.**
That is the wrong host. The API is served from the Claude for Government service hostname, which is the host you use for the admin portal. A tenant restriction enforced by your network applies to these requests too, so include it in the check.

**No `tenant.*` events arrive.**
Types such as `tenant.sso_configured`, `tenant.admin_added` and `tenant.config_set` come back only for keys created in the tenant admin portal. A key from an organization admin portal won't return them.

**The SIEM has a gap after a long outage.**
The usual setup is a scheduled worker that polls at a fixed interval, posts each event to the SIEM's HTTP ingest endpoint, and stores a time watermark so the next run continues from there. If that worker is more than 30 days behind, the missed stretch can't be recovered.

**Tool events from Claude sessions are missing.**
They belong to another stream. The OpenTelemetry export from the Claude applications delivers per-session tool and telemetry events to a collector you specify through **Telemetry endpoint** on the Config page. The Compliance API carries administrative audit events.